An office manager at a dental supply firm returned a shipment last month and also has several unpaid invoices from the same supplier. She wants to see the bills and the refund owed to her as separate items, not one blended amount.

According to the QuickBooks report traps file in Anthropic's Small Business plugin, the call that shows this is `qbo_accounting_get_ap_aging_detail`, the detail version of the accounts payable (AP) aging report. It lists every open bill and every credit as its own row with the right sign. Its sibling, `qbo_accounting_get_ap_aging_summary`, behaves differently on the same day's data: it subtracts credit memos, overpayments and returns inside the aging buckets, so the two kinds of item are already netted together.

The plugin's skills are told to read the detail rows and total them, reporting her return as a credit rather than folding it into the bills.